A pause after automatic summarization in the Claude Messages API does not always carry the same stop reason. It is `compaction` in the ordinary case and `refusal` when safeguards block the summary, so a lone test of `stop_reason == "compaction"` lets the second kind through unnoticed. Applications that enable `pause_after_compaction` on the beta `compact_20260112` threshold compaction edit detect all pauses by searching the response content for a `compaction` block.